**A push to a feature branch changed nothing**

Beatriz, a developer at a radio broadcaster, edited a plugin on a working branch in GitLab and pushed it. She then asked a producer to try the new version in Claude, and the producer saw no difference, though automatic updates were switched on.

This is how organization plugin sync on claude.ai treats a GitLab-hosted marketplace, the project that lists the organization's plugins. Sync reads the project's default branch. With **Sync automatically** turned on, only a push to the default branch starts a sync, so pushes to other branches trigger nothing.

To get her edit to the producer, Beatriz has to land it on the default branch of the marketplace project. The rule holds for gitlab.com and self-managed instances, both reached through a GitLab configuration, which is in public beta.